# Troubleshooting: Claude Code refused to publish an artifact

Both problems below appear in the Artifact tool result and end with `Nothing was published.`

## Symptom: a hook is configured for file edits

```text
Refusing to apply edits to <path>: a hook is configured for file edits in this session, so a publish can't apply edits here. Edit the file, then publish it without edits. Nothing was published.
```

**Cause:** Claude attempted a one-step update, meaning a publish that carries a small change to the artifact's file. A session with a `PreToolUse` hook or a mod on `Edit` or `Write` can't use one-step updates. The file is left as it was.

**Fix, in order of escalation:**

1. When Claude continues by editing the file and publishing it, leave it alone.
2. When Claude stops at the message, ask it to edit the file and publish.
3. When the message recurs, quit Claude Code and relaunch it.
4. When a relaunch doesn't end it, turn off one-step updates.

## Symptom: the file can't be read as clean text

```text
file_path: the source file is not valid UTF-8 text (first invalid byte at line 12, column 40). It may be saved in another encoding or contain binary data. Rewrite it as UTF-8, then publish again. Nothing was published.
```

**Cause:** The bytes don't decode as text. A related message covers text containing the replacement character `U+FFFD`. Both refusals come before any upload and identify the first position to fix, with a count like `(+2 more)` if there are others.

**Reading the encoding name:** UTF-8 is what Claude Code decodes with, unless the file begins with a little-endian UTF-16 byte-order mark. An undecodable file of that kind is reported as `UTF-16`, and UTF-8 is still the encoding to rewrite it in.